**Q: Did Claude Code get some way of drawing graphs right in the terminal? When did that happen?**

Yes. Anthropic's changelog entry dated November 20, 2026, titled "Claude Code can now draw charts in the terminal," announced the feature for the command-line interface (CLI). The charts are drawn through easel, which the entry described as a new built-in mod. The announcement covered two ways that charts appear: a user can ask Claude Code for a chart, and charts are shown under metrics results from Model Context Protocol (MCP) servers. The screenshot that accompanied the entry showed a prompt asking for a chart, answered by blue bars ranking five regions.